**Eval runner exits with code 2 during hill-climbing. What does that mean?**

Look at the eval scaffold's harness-integrity gate, a check in the `/claude-api hillclimb` runner that detects changes to the eval harness. The runner computes a hash over three things: itself, any lockfile that sits beside it or in the directory it is run from, and the files listed in `_state.json.harness_paths`. It compares the result with the hash last recorded with `--approve-harness`. When the two differ, the runner exits with code 2. Check those files for a change since the last approval, review the diff, and if you accept it, run `--approve-harness` yourself to record the new hash.